A screenwriting assistant detects when a writer slows down and then asks for the long conversation to be stored for longer. Each time it does, one request is unexpectedly expensive.

This comes from changing the Claude API's prompt cache duration mid-conversation. The cache stores a prompt prefix for 5 minutes or 1 hour. Anthropic tested the switch on the Messages API with Claude Fable 5.1, Claude Opus 5.5, Claude Sonnet 5.5 and Claude Haiku 5.5, with no tools. In a conversation cached at 5 minutes, the first 1-hour request that added a turn read nothing and wrote the whole prompt at the 1-hour price (55 of 55). The next 1-hour request read everything (36 of 36), so the cost falls once.

A system prompt cached at 1 hour from the first request was still read (12 of 12), so the developer can cache it that way from the start.